The `model:` argument of `LanguageModelSession` decides whether a session runs on Apple's on-device model or on Claude through Claude for Foundation Models, a Swift package in beta for the OS 27 releases. Both share the session API, so changing that argument is the whole switch. The on-device model is fast, private and works offline, though it is sized for lightweight tasks. Claude is the escalation for larger context, frontier reasoning, or server-side tools like web search and code execution.

```swift
let model = ClaudeLanguageModel(name: .sonnet5, auth: auth)
let session = LanguageModelSession(model: model)
```